The operator of an online spreadsheet helper installs the `cma-sandboxes` Helm chart for Claude Managed Agents (beta) on two clusters, one on Amazon EKS and one on Google Kubernetes Engine (GKE). He had planned a script to start spare pods ahead of demand. Before he writes it, he sees two pods already waiting on EKS with no session attached, and none waiting on GKE.

Those pods are the chart's warm pool: sandboxes held ready for new sessions. The chart's `sandbox.warmPoolSize` setting controls the count, and its default is two. On EKS, the pre-starting script is unnecessary because the chart already does that work.

GKE is the exception. The chart keeps the warm pool on other clusters but not there, so the empty result on his GKE cluster isn't a fault in the install.